**Briefing: what World Wide Technology put in place for company-wide Claude use**

*Subject.* World Wide Technology (WWT), a technology solutions provider profiled in an Anthropic case study, extended Claude from its engineers to all employees. The rollout had four parts.

*Tools.* Engineers began with Claude in February 2026. In April, a workforce AI summit gave every employee Claude Cowork, Claude Code and Claude's premium models.

*Data access.* The case study calls access to Claude only half of the rollout, because a tool that cannot reach company data cannot do much of the company's work. WWT brings structured data in through endpoints and unstructured data in through a dedicated platform. Both routes feed MCP servers, which is how Claude reaches the data, and those servers sit behind gateways that control who can see what.

*Hosting.* Employees got an environment where they can publish and host the applications they build, so a business team could see its idea working without waiting in IT's queue.

*Division of labor.* Business teams prototype the tools they need in Claude. IT takes the prototypes that prove themselves and hardens them into enterprise applications. Greg Schloemann, VP in WWT's AI Transformation Office, said that letting the people who own a process build it first shows IT how the work really runs.

*Rationale.* WWT chose Claude for two reasons. Claude could work as an agent, carrying a task through many steps, and that capability could reach everyone in the company: Claude Code for engineers building software, and Claude for sellers, sales operations and other teams. One set of tools served both groups, and access to company data could be governed in one place.